`lapsed` is an `action` value on `org_security_control_attestation_updated` activities in the Activity Feed of Anthropic's Compliance API. It means that the check result or the control's current value differs from the one that the Security posture attestation was saved against. The current value can change with no setting changed, for example when Anthropic rewords it. `status` is the value that ended: `completed`, `accepted_risk`, or `control_failed`. The activity can come later than the change that caused it.